# Runbook: Closing Down a Finished Prototype on Claude Managed Agents

Use this checklist when a prototype built on Claude Managed Agents (beta) has ended and its resources need tidying. Method names are the Python and TypeScript SDK names under `client.beta`.

**1. Sessions and environments.** A session is a run of an agent. For sessions and for environments you have a choice, because both offer `delete` as well as `archive`.

**2. Vaults, credentials and memory stores.** These three also come with both operations, so `vaults.delete` and `vaults.archive` are equally valid, as are the matching pairs on `vaults.credentials` and `memory_stores`.

**3. Session resources, files, skills and individual memories.** None of these can be archived. Removing one means calling `delete`, for example `sessions.resources.delete` or `memory_stores.memories.delete`.

**4. Memory versions.** Leave these out of both the delete pass and the archive pass. A memory version supports neither operation; `memory_stores.memory_versions.redact` is what the SDK provides for it.

**5. Session threads.** No `delete` method exists for a thread. Retire it with `sessions.threads.archive`.

**6. Agents, last of all.** An agent, the saved configuration that sessions start from, can't be deleted either, which leaves `agents.archive` as the single way to retire it. Confirm with the team before making this call, since it cannot be reversed. Once archived, the agent is read-only, no new session can reference it, and the API has no unarchive operation. Sessions that already exist continue.

If anyone might want to start another session from the prototype's agent later, skip step 6 and leave that agent unarchived.